**What applies at launch before current settings arrive?**

Between starting up and receiving the latest settings from the Enterprise Admin Console, Claude Desktop 2.7032.0 and later still has some settings to apply. They come from the previous download, part of which the device saved. The saved portion lasts until the user signs out of Claude Desktop, which removes it. This stored subset is the configuration copy kept on each device.